A React-based competitive intelligence dashboard is one format in which Claude can deliver sales battlecards, the per-competitor reference cards that reps use. The dashboard has a list view showing all of the competitors and a detailed battlecard for each one. The prompt can also set the visual style. One example instruction to Claude reads: "Build it like a modern analytics dashboard - clean, flat, metric-dense, with that tech meets creative minimalism. Think calculator app but for competitive intelligence."